An IT volunteer at a community centre keeps a simple list of the tools the staff use and the addresses each one talks to. A colleague has asked to add a plugin for looking up mosques, and the volunteer wants to know how many parts it has and where they connect.

For the Masjidbox plugin for Claude, the answer is under "What's included" on its marketplace listing. Two components come with it. One is named Masjidbox and the other is named Masjidbox Docs. Both connect to the same host, mcp.masjidbox.com, so the volunteer's list needs two component names and a single address.

The plugin as a whole finds a masjid (mosque) and reads its times, details or donation campaign, and it lets developers search the Masjidbox API's docs from their editor.